Split domains, the beta feature that routes one verified domain through several identity providers, gives a Claude parent organization a way to test a new identity provider before rollout. An admin adds the new provider to the domain with the setting "Hidden at sign-in", then tests sign-in from its tile in the identity provider's app dashboard. After testing, the admin shows the new provider and removes the old one. This is available on Enterprise plans and Claude Platform to parent organizations enrolled in centralized management.